To grade homework, a coding bootcamp platform has Claude write a small test file and run it against a student's script. The developer currently decides whether the run passed by searching Claude's prose for words like "error" or "worked", which misfires often.

The Claude API's code execution tool, which runs code in a sandboxed container on Anthropic's infrastructure, reports outcomes in structured blocks. Declaring the tool gives Claude `bash_code_execution` for shell commands and `text_editor_code_execution` for creating, viewing and editing files. Each has a matching result block in the response:

- `bash_code_execution_tool_result` holds the code execution output. Check its `return_code` for success or failure.
- `text_editor_code_execution_tool_result` holds the results of file operations.

The grader should read `return_code` to judge the test run, and look at the text editor result block to see how writing the test file went.